Preparing a workshop, an instructor named Jonas keeps editing notebook cells by hand to try a different model or a lower effort level, and the periodic status output clutters his projector.

The Claude Cookbook recipe "Multi-agent teams under latency pressure and budgets" (Python) reads three settings from environment variables and one from a constant:

```python
MODEL = os.environ.get("COOKBOOK_MODEL", "claude-fable-5-1")
EFFORT = os.environ.get("COOKBOOK_EFFORT", "xhigh")
USER_ID = os.environ.get("COOKBOOK_USER_ID")
PROGRESS_EVERY = 30
```

`COOKBOOK_MODEL` applies to every agent and defaults to `claude-fable-5-1`. `COOKBOOK_EFFORT` defaults to `xhigh` and takes `low`, `medium`, `high`, `xhigh` or `max`. `COOKBOOK_USER_ID` is optional and is sent as `metadata.user_id` if set. `PROGRESS_EVERY` is the number of seconds between printed progress lines, and Jonas can set it to `None` to print none. If he switches models, the effect may vary: the approach has not been fully tested on Claude Opus 5 and earlier models.